About 750k words per million tokens is the estimate for Claude models that predate the current tokenizer, and it overstates what newer ones hold. A million tokens now covers roughly 555k words, or around 2.5M Unicode characters. The change comes from the current tokenizer, introduced with Claude Opus 4.7, so word-based estimates of what fits in a 1M-token context should use the figure matching the model's tokenizer.